When a piece of financial work spans more than one task, such as researching a company and also valuing it, a single specialized tool may cover only part of the job. Many workflows of this kind gain from several tools working together, which is why combining Skills is among the best practices for Claude for Financial Services Skills. Each of the six gives Claude targeted capabilities for one kind of analysis, research or document. They are in research preview, reserved for Claude for Financial Services users who are granted access after joining the waitlist.